**My dashboard shows a Slack channel with Claude on, its workspace with Claude off, and the channel using the workspace's model. Bug in my code?**

No, that combination is valid. Claude Tag, whose API is in beta for Claude Enterprise organizations, resolves inheritance one setting at a time. `enabled`, `model`, `environment_id` and `guest_policy` each take the value of the nearest level that sets them, looking at the channel, then its workspace, then your organization's Slack defaults.

Say the workspace stores `enabled` as `false` and `model` as `opus`, and the channel stores only this:

```json
{"enabled": true}
```

Claude is on in that channel because the channel's value is nearest, and the model is `opus` because the channel sets none and the workspace does.